**Keeping an older desktop automation alive on Amazon Bedrock**

Two weeks before peak season, a travel agency wants a stronger model behind the agent that clicks through a hotel supplier's booking screens. Nobody has time to rewrite the mouse-and-keyboard integration, which was built on the earlier computer use tool, `computer_20251124`. The agency calls Claude through Amazon Bedrock.

Amazon Bedrock is the one platform where Claude Fable 5.2 and Claude Mythos 5.2 still accept that tool, so the rewrite can wait. With the InvokeModel API, the request body lists the beta name in its `anthropic_beta` array:

```json
{
  "anthropic_beta": ["computer-use-2025-11-24"]
}
```

The exception doesn't travel. On any other platform, declaring `computer_20251124` to either model returns a 400 `invalid_request_error`. If the agency later leaves Amazon Bedrock, it needs the `computer_toolset_20260801` toolset, which is how both models otherwise support computer use.